**The "read-only" helper that changed a file**

Victor, a site reliability engineer, defined a research subagent in Claude Code and left Write and Edit out of its tools. He later finds that it modified a configuration file.

```yaml
---
name: safe-researcher
description: Research agent with restricted capabilities
tools: Read, Grep, Glob, Bash
---
```

The cause is Bash. A subagent with `tools: Read, Grep, Glob, Bash` can still change files through Bash, even without Write or Edit.

Switching to `disallowedTools: Write, Edit` wouldn't close the gap. That entry removes only Write and Edit, and the subagent keeps Bash, MCP tools, and the rest of its available tools.

Because this researcher only needs to search and read, Victor removes Bash from the `tools` list, leaving `Read, Grep, Glob`. If he needed Bash, he could deny specific commands with Bash deny rules in `permissions.deny` in his settings.